**Adding status labels to code that already flags errors**

Existing tool-handling code for the Claude Messages API may set an error flag on each result, true for failures and false otherwise. When such code adopts async tools and begins writing `status`, it has to drop `is_error` from those blocks, including the harmless-looking `is_error: false`. A block carries one field or the other. Failures can move to `status: "failed"`, which keeps the same requirement as `is_error: true`: the `content` is non-empty text.